A brand guideline section that looks reasonable, yet would gain from more data or a team's confirmation, has its own grade in Tribe AI's Brand Voice plugin for Claude Cowork. The grade applies when two or more of five conditions are true. The section may rest on only one or two corroborating sources, or be inferred from patterns instead of explicit instruction. Minor inconsistencies may have been settled by recency or authority, the guidance may be actionable only after some interpretation, or one conflict may remain unresolved. The plugin's confidence scoring methodology names this grade Medium confidence.